A university lecturer saved several seminars to the cloud in one week, and a student who missed Tuesday has asked about that session. The lecturer needs to see what was recorded and then pull up the right one.

Her Claude setup includes the partner-built Zoom plugin from Anthropic's knowledge-work-plugins repository. Its `zoom-mcp` skill describes a list-then-retrieve workflow using two tools on Zoom's hosted MCP server, the service that gives AI agents access to recordings:

```text
recordings_list
  userId: "me"
  from: "2026-03-01"
  to: "2026-03-06"
→ choose a recording target
→ get_recording_resource  meetingId: "MEETING_UUID_OR_RECORDING_ID"
```

The first call, `recordings_list`, uses `userId: "me"` and a `from`/`to` date range. From its results she picks Tuesday's seminar as the recording target. The second call, `get_recording_resource`, requires `meetingId`, which is set to the meeting UUID or the recording ID of that target.